Version 5.15 is the earliest Lens Studio release that the Claude marketplace listing names for its Lens Studio extension. The order of steps matters as well as the version: the user launches Lens Studio 5.15 or a later release, and only afterwards installs the extension. A proper connection depends on an active Lens Studio session, which is why the listing for the Lens Studio extension places this warning at the top.